**Why early messages are missing after pulling a long cloud session into the terminal**

A long Claude Code cloud session can arrive in your terminal without its opening messages, with Claude working from a summary of them. The original text is still readable: open the cloud session on claude.ai or in the Claude mobile app and scroll up. The cause is compaction, which Claude Code performs automatically when a session grows long. Messages that compaction has summarized are left behind when you teleport the session with `claude --teleport`.